**What's the expected format for the chat message after a hill-climb round finishes? I tend to write three paragraphs.**

Lead with one line. In the `/claude-api hillclimb` loop for improving a Claude app against an eval, each round is reported with a headline that names the variant, shows how the test score moved and describes the change:

```
v3 test 0.71 -> 0.74, change: <one line>
```

What follows the headline depends on your report. With the full viewer, add a pointer to `report.html#tab=summary`. With the lite report, paste the markdown status table underneath. The longer explanation of which variant is winning and why belongs in `narrative.md`, not in chat. Send the headline only after every case in the round has landed.